A warehouse operations agent sometimes loses its place mid-task. A reply arrives normally, yet the next turn fails with a 404 and `thread_not_found`, and the developer wants a list of suspects.

The agent uses message threads (beta on the Claude Messages API, header `message-threads-2026-08-12`), which keep a conversation on the server briefly so each continue request sends only new messages. The error doesn't state its cause. Possible causes include these:

- The thread has expired.
- The previous turn was served without being stored, as happens with a response ending in a tool call that `max_tokens` cut off.
- The previous response came from a fallback model.
- The previous response has not finished generating.
- The previous response holds a `compaction` block, or the new messages hold one that has a summary.

For a tool-heavy agent, the second item is worth checking. General recovery is a new create request with the full conversation, `system` and `tools`.